Halfway through reviewing a wide timetable, a school administrator's automation needs to see the columns hidden off the right edge of the screen. The tool is built on the browser toolset of the Claude Messages API, and the administrator's colleague asks how sideways movement is expressed.

The `scroll` action handles it. It scrolls at a viewport position and takes a `scroll_direction` of `"up"`, `"down"`, `"left"` or `"right"`. Its `target` must be a coordinate target (`BrowserCoordinateTarget`): a point in viewport pixels, with `x` counted from the left edge and `y` from the top. An element reference such as "ref_7", which click actions accept, does not fit here. To bring a referenced element into view, the toolset has a separate `scroll_to` action.

An input that scrolls right at a point over the timetable:

```json
{
  "scroll_direction": "right",
  "target": {"type": "coordinate", "x": 640, "y": 360}
}
```